`ZOOM_BOT_JID` is the target bot identifier among the standard `.env` keys for a Zoom Team Chat app. The partner-built Zoom plugin in Anthropic's knowledge-work-plugins repository describes it in its Team Chat environment variable reference as needed for chatbot flows. The value is found in the Team Chat app/chatbot configuration after setup.

```
ZOOM_BOT_JID
```